**How is a run of the legal-clinic `status` skill supposed to end? Does it pick the next move for the case?**

It ends with a set of choices, and a lawyer makes the selection. The `status` skill in Anthropic's legal-clinic plugin, from the claude-for-legal repository, tells Claude to close with the next-steps decision tree, a set of options for what to do next. That tree is defined in the `## Outputs` section of the plugin's CLAUDE.md config file. Claude is told to customize the options to whatever the skill just produced, whether that was a client update, an internal summary or a court report. The skill puts the division of labor this way: "The tree is the output; the lawyer picks."